Evidence that an installation setting was removed from an organization-owned plugin turns up in two places: the Activity Feed and the response to the request. It does not turn up in the plugin's `updated_at`, which the removal leaves untouched. The response from the Claude Enterprise Plugins API names the plugin and the target in place of an `id`, and its type is `plugin_installation_setting_deleted`. Removing the organization-wide setting gives this shape:

```json
{
  "type": "plugin_installation_setting_deleted",
  "plugin_id": "plugin_01Hq3vX8kZcN2mB7pR4tY9wL",
  "target": { "type": "organization" }
}
```